`actor.type` is the discriminator on a Compliance API activity, and a client should read it before touching other actor fields. When its value is `user_actor`, the activity includes `actor.user_id` and `actor.email_address`. The fields `actor.ip_address` and `actor.user_agent` are missing on some actor types, with `anthropic_actor` and `scim_directory_sync_actor` as two examples.